Customer health scores, renewal timelines and product usage are three kinds of Gainsight CS data that a person can ask Claude about in natural language, for example by asking when a customer's renewal is due. This capability is claimed by the Claude marketplace entry that links Claude directly to Gainsight CS, which is named Gainsight (CS).